Onboarding notes for a hotel-booking site's stand-up bot tell engineers to always type the word "Jira," or the bot won't look anything up. The bot runs on `claude-sonnet-5-5` with a Jira tool server attached, and a new hire asks whether the rule is real.

It is not needed. The server is attached through the MCP connector, the beta Messages API feature for remote Model Context Protocol (MCP) servers. Supported Claude models, `claude-sonnet-5-5` among them, call an MCP tool when the request maps to the tool's described capability, whether the user is explicit or not. "Search Jira for open bugs" is the explicit form. "What's blocking the release?" never names the service, and with a Jira server attached it can trigger a call too.

If the team finds Claude too eager or too hesitant, the place to adjust is the system prompt, which can steer how readily Claude calls MCP tools.